**I've added both Claude Microsoft 365 connector apps through Graph Explorer. How do I actually grant consent now?**

As the Global Administrator, open an admin consent link in your browser for each app. Swap `YOUR_TENANT_ID` for the Directory (tenant) ID, which you'll find under **Entra admin center > Overview**. Start with **M365 MCP Client for Claude**:

```text
https://login.microsoftonline.com/YOUR_TENANT_ID/adminconsent?client_id=08ad6f98-a4f8-4635-bb8d-f1a3044760f0
```

Follow with **M365 MCP Server for Claude**:

```text
https://login.microsoftonline.com/YOUR_TENANT_ID/adminconsent?client_id=07c030f6-5743-41b7-ba00-0a6e85f37c17
```

Read the consent screen before accepting. It shows every permission the Microsoft 365 connector asks for, and that list includes the permissions that allow Claude to change content. Select **Accept** for each of the two apps.